"Where do I manage our keys?" asks a developer at a freight-tracking startup. She has been told to set up the company's own key for Claude Platform and has opened the Data retention page in the Claude Console, yet she sees nothing about encryption there.

She is looking for the **Encryption keys** section, which is part of customer-managed encryption keys (CMEK). She is on the right page, but one selection comes first. At the top of the Data retention page is a dropdown menu, and she needs to select **Organization** from it to see the section.

Should the section remain hidden with **Organization** selected, two explanations are possible: her role doesn't include it, or CMEK isn't turned on for her organization.